# What a Claude Code cloud session can connect to by default

A developer named Kofi kicks off a remote task that needs to install dependencies, and he wonders whether it will reach the internet at all. Claude Code cloud sessions, which run each task in its own VM on an Anthropic-managed environment, connect by default to Anthropic's trusted list: package registries, GitHub and cloud SDKs.

If Kofi's organization uses shared environments, ones that Owners publish with settings members cannot change, the network access the Owners set on each shared environment applies in place of that default. The setting has stated exceptions. Connector traffic, GitHub traffic and Anthropic API traffic are not limited by it, so an Owner tightening network access on a shared environment should not expect it to cover those three.